A solo developer has a podcast show-notes agent that looks up guests on the web. She passed every safety option she could find to the toolset's constructor and now assumes that the library handles the rest.

It handles half. Safe use of the browser toolset (beta, in the Python and TypeScript SDKs) has six steps, and the SDK applies three of them through the policies and the callable she passes: the URL policy for `navigate`, the confinement of uploads and downloads, and the `confirm` gate on consequential actions.

The other three belong to her driver, which is the code that operates the browser, and to her deployment. The driver intercepts requests and checks each one with the same rules as the URL policy. The container gets an egress policy so that the network blocks what the driver can't see. Each session's browser runs in a dedicated container or VM.